An account rep would like the quote to carry a friendly line saying the usual markup was applied, thinking it reassures the customer. The plant's quoting tool is the Claude for Manufacturing plugin, and she wonders whether the line can go in.

It cannot. The plugin's outbound document check tells Claude to read the delimited sendable block alone before sending and to reject it if it holds any of these:

- any rate value, whether read from an `MFG_*` environment variable or from the plant profile, confirmed or placeholder, or a figure that is such a value times something
- the word "margin" in any form, including "standard margin applied," a margin percentage or a margin line
- any description of how a price was arrived at: default rule, customer-specific rule, discount tier

Her line describes the pricing rule, so it belongs on the internal cost sheet.